A freight-bike courier firm's sync job wraps each chat in its own error handler, expecting that one bad record gets logged and skipped. One night the job stops with a 503 and has no records at all from that request.

The Compliance API for Claude Enterprise returns each chat's tags, the key-value labels users set, in a `tags` object. When the API can't read a chat's tags, the request returns a 503 error. On List chats, a single chat with unreadable tags fails the whole page of results, so per-record handling never gets a chance to run. Get chat messages also returns tags and can fail with the same 503.

The fix belongs at the request level: retry the same request with backoff, waiting between attempts, and move to the next page only after this one succeeds.